Scopes on a Compliance Access Key (`sk-ant-api01-...`) determine which Claude Compliance API endpoints the key may call, and they cannot change once the key exists. Every scope the integration needs should therefore be selected at creation: for example `read:compliance_activities` for the Activity Feed and `read:compliance_org_data` for organizations, roles, groups, effective settings and Security posture. Gaining a scope that was left out means creating another key that includes it.